Anthropic's Model Safety Bug Bounty Program includes a term on data use. Participants agree that all data submitted to Anthropic in connection with the Program, including through Anthropic's products and services, may be used, stored, shared and/or published by Anthropic. This permission lasts indefinitely and serves Anthropic's safety research, model development and related purposes. Anthropic has no further obligation to the participant for such use.